**Option+P does nothing in Claude Code on my Mac. Is the shortcut broken?**

Probably not. Claude Code uses the Option key for some shortcuts, such as Option+P to switch models and Option+Enter for a newline, but most macOS terminals don't send Option as a modifier by default. Those shortcuts do nothing until you enable that behavior in the terminal.

The setting is usually labeled "Use Option as Meta Key". Meta is the historical Unix name for the key now labeled Option or Alt. In Ghostty, Kitty, and other terminals without their own specific steps, look in the terminal's configuration file for an Option-as-Alt or Option-as-Meta setting.